Command by Asana is a product for managing large engineering teams. Asana's engineering organization now runs on it, according to Anthropic's September 29, 2026 article, and uses it to manage the automated coding loop in which customer feedback is synthesized and coding agents turn it into pull requests. In Command, a team space holds a group of 10 to 12 engineers who work on one product.